Now that a wedding is over, its planner wants to review which Claude chats she shared with vendors, stop sharing them, and dig up one conversation she archived earlier.

She uses the new look, the beta layout for Claude on the web and Claude Desktop that is rolling out gradually on Free, Pro, Max, and Ultra plans. There, both lists are in Library, the sidebar area for chats and artifacts. Her shared chats are at Library > Anyone > Shared by you. Archived chats, if she has any, are at Library > filter icon > Status > Archived.

Sharing and unsharing use the same controls. She can click Share in the upper right corner, or use the "···" next to the chat's title.